OAuth Authorization Server Metadata tells a Model Context Protocol (MCP) client which registration mechanisms an authorization server supports. Under version 2026-07-28, `client_id_metadata_document_supported` indicates support for Client ID Metadata Documents, and `registration_endpoint` indicates support for Dynamic Client Registration, which is deprecated as of that version. An authorization server advertises the first capability like this:

```json
{
  "client_id_metadata_document_supported": true
}
```